**Storing the identifier of a submitted job**

A backend engineer at a translation agency is designing a table to track bulk jobs sent to Claude. She looked at one identifier, counted its characters, and plans a fixed-width column with a pattern check.

Creating a batch through the Claude API's Message Batches API, with `POST /v1/messages/batches`, returns a `MessageBatch` object. Two of its fields identify it:

```json
{
  "id": "msgbatch_013Zva2CMHLNnXjNJJKqJ2EF",
  "type": "message_batch"
}
```

The `type` is always `"message_batch"`, so her code can depend on that value to recognize the object. The `id` is a unique identifier, but the format and length of IDs may change over time. A variable-length text column that stores the string as received suits it, and she should drop the check on prefix and character count.